**`sessions.events.stream` and `sessions.threads.events.stream` side by side (Python)**

`client.beta.sessions.events.stream` and `client.beta.sessions.threads.events.stream` are the two Python SDK methods that open Claude Managed Agents (beta) streams. Both accept `event_deltas=["agent.message"]` to receive live text previews. The first takes the session ID positionally. The second takes the thread ID positionally and the session ID as the keyword `session_id`.

```python
client.beta.sessions.events.stream(
    session.id, event_deltas=["agent.message"]
)

client.beta.sessions.threads.events.stream(
    child_thread.id,
    session_id=session.id,
    event_deltas=["agent.message"],
)
```